**BAA plus Legacy ZDR: where does EFS go?**

*We have a BAA with Anthropic and Legacy ZDR. Want Enterprise Frontier Safeguards. Do I just confirm the current org has no PHI?*

No, don't make that confirmation. When a company has both a Business Associate Agreement (BAA) with Anthropic and Legacy Zero Data Retention (ZDR), it should use Enterprise Frontier Safeguards (EFS, in beta) in a new organization. Leave the current organization alone: don't confirm that it is free of protected health information (PHI) in the Verification Portal (portal.anthropic.com), and don't give that confirmation through your Anthropic account team either. Both routes are off the table for this combination.